`ok.Message.Content` is the collection of content blocks in a succeeded Claude message batch result, with `ok` coming from `TryPickSucceeded(out var ok)` in the Anthropic C# SDK. `.Select(b => b.Value)` unwraps each block, `.OfType<TextBlock>()` keeps the text blocks, and `.Text` supplies the string to print. Both `Select` and `OfType` come from `System.Linq`.

```csharp
foreach (var text in ok.Message.Content.Select(b => b.Value).OfType<TextBlock>())
{
    Console.WriteLine($"{item.CustomID}: {text.Text}");
}
```